When a single connection must end in Linked billing (Claude Platform OAuth, beta), only one back-end route can do it: a revocation request to `auth.claude.com`, sent with your app's client authentication and no beta header. When all of your app's connections on a user profile should end, that request works too, and so does a second option. The alternative authenticates as your operator service account against `api.anthropic.com` and requires the `user-profiles-search-2026-08-30` beta header; it is the unlink endpoint.